# What a bare advisor definition leaves at its defaults

The advisor tool, a beta feature of the Claude Messages API (beta header `advisor-tool-2026-03-01`), lets the model answering a request, called the executor, consult a stronger advisor model partway through generation. Three required strings are enough to add it to `tools`:

```json
{"type": "advisor_20260301", "name": "advisor", "model": "claude-opus-5-6"}
```

Only the third string is a choice. `type` has to be `"advisor_20260301"` and `name` has to be `"advisor"`. `model` holds the advisor's model ID, which has to form a valid pair with the executor, and advisor calls are billed at that model's rates.

Leaving out the optional parameters has four consequences.

1. **Calls are not counted against any cap.** `max_uses` defaults to unlimited.
2. **The advisor can write up to its own output cap.** An omitted `max_tokens` falls back to the advisor model's limit. A value that you supply must be 1024 or more, and it covers the advisor's thinking and text together on each call.
3. **Results say nothing about why the advisor stopped.** The `stop_reason` field appears in an advisor result, whether plaintext or encrypted, only when the tool definition sets `max_tokens`.
4. **The advisor's transcript is not cached.** `caching` defaults to `null`, which means off.

Those six names (`type`, `name`, `model`, `max_uses`, `max_tokens`, `caching`) are specific to this tool. The definition also accepts four properties that any tool definition can carry: `cache_control`, `allowed_callers`, `defer_loading` and `strict`.

Managed Agents is configured differently. There you set `advisor` in the agent's `multiagent` block, and neither `max_uses` nor `max_tokens` is offered.